Getting suggested fixes for failing tests in a single file takes a short Claude Code slash command. The user passes a test file, documented in the frontmatter as `argument-hint: [test-file]`, and the command runs it inline, with `$1` standing for that first argument:

```markdown
Run tests: !`npm test $1`
```

Permission comes from `allowed-tools: Bash(npm:*)`. The prompt then instructs Claude to examine the test results and propose fixes for whatever failed. In the command-development skill of the plugin-dev plugin, this example carries the name "Testing Pattern".